**Should the customer's ID go somewhere inside the `messages` list when I call Claude from Python? I run a multi-tenant app and want each call tied to the right tenant.**

Keep it out of the conversation. In the Python SDK for the Claude API, `client.messages.create` takes a `user_profile_id` argument that sits next to `model`, `max_tokens` and `messages`. Its value is the ID of a user profile, the record that registers one end customer (these IDs start with `uprof_`).

```python
message = client.messages.create(
    model="claude-opus-5-6",
    max_tokens=16000,
    messages=[{"role": "user", "content": "Summarize this ticket"}],
    user_profile_id=profile.id,
)
```

Here `profile` is the object that `client.user_profiles.create` returned for that tenant. Pass the argument on every request for the tenant, because a request with no profile isn't attributed to any customer.